# Code review: a Claude Code hook that always asks for a retry

**Change under review.** A teammate added a `PermissionDenied` hook to Claude Code. That event runs when the classifier of auto mode denies a tool call. The hook returns this JSON for every denial:

```json
{
  "hookSpecificOutput": {
    "hookEventName": "PermissionDenied",
    "retry": true
  }
}
```

The change description reads: "Overrides auto mode denials so the command goes through."

**Comment 1: the description is wrong.** The JSON shape is correct, but `retry: true` overrides nothing. Claude Code adds a message to the conversation telling the model that it may try the tool call again, and the denial itself is not reversed. Please reword the description.

**Comment 2: some denials ignore the flag.** `PermissionDenied` also fires when the classifier produced no verdict, either because its response didn't parse or because a safety check separate from auto mode refused the classifier's own request. Claude Code ignores `retry: true` in both of those cases. The rejection message already tells the model whether to retry later or move on, so the hook has nothing to add there. You can recognize these denials because the input's `reason` starts with `Auto mode could not evaluate this action and is blocking it for safety`.

**Comment 3: declining needs no special output.** If you later limit retries to certain calls, the other branch can return `retry: false` or no JSON at all. Either way the denial stands and the model gets the original rejection message.

**Suggestion.** Retrying is one of three intended uses of this event. The others are logging denials and adjusting configuration, and logging first would show which denials the team actually meets.